Before a rollup rule is created in TRES Finance, it can be checked for whether it matches nothing, overlaps with another rule or contains a config mistake. That check works out the exact set of sub-transactions the fully specified rule will claim once all of its filters are in force. It stops at measurement and flagging: no mutation is executed and no new rollup is designed, since design is left to `tres-rollup-rules`. In the TRES Finance plugin for Claude Code, the skill that performs this check is `tres-rollup-review`.